Jay Martin is the Marketing and Communications Manager at Montgomery County Food Bank, a Texas nonprofit with a staff of 46 at the time of its Claude customer case study. In that case study he summed up what Claude does for a small team: "If you want your team of five to feel like a team of 15, use Claude. It allows more focused and precise work."